# How to ship npm or Bun packages with a Claude Code plugin

A plugin's hooks and MCP servers often need Node.js packages. Claude Code installs the npm or Bun packages declared in the plugin's own `package.json` into each cached version directory it creates: on install, on update to a new version, and at session start when an enabled plugin isn't cached yet, such as on a new machine. No setting or environment variable disables this install.

1. **Put both files in the plugin root.** The install runs only when the root holds a `package.json` and a supported lockfile.

2. **Pick the lockfile, which picks the package manager.** `bun.lock` selects Bun. `npm-shrinkwrap.json` or `package-lock.json` selects npm. With several present, Claude Code takes the first match in the order `bun.lock`, `npm-shrinkwrap.json`, `package-lock.json`.

3. **Prefer an npm lockfile.** It reaches the most users. Claude Code runs the matched package manager from the user's PATH and doesn't try the other lockfile when that manager is missing. A plugin containing both `bun.lock` and `package-lock.json` matches Bun, and a user without Bun gets no npm attempt.

4. **Use `npm-shrinkwrap.json` for an npm-source plugin.** npm excludes `package-lock.json` from published packages.

5. **Replace unsupported lockfiles.** Claude Code skips the install for `bun.lockb`, Bun's binary lockfile, because it can't be checked; ship a text `bun.lock` or an npm lockfile. It also skips `yarn.lock` and `pnpm-lock.yaml`, which should be replaced with an npm lockfile.

6. **Check `lockfileVersion`.** An npm lockfile needs `2` or `3`, which npm 7 or later writes. A `bun.lock` needs a value no higher than `2`.

A layout that qualifies:

```text
my-plugin/
  package.json
  package-lock.json
```